Two seemingly harmless actions in the Verification Portal can block a link for some companies: switching to the internal Anthropic organization, and opening the portal from it. The risk lasts until that internal organization is linked to the one serving the company's customers, so both actions should wait. The companies affected are those that offer their customers Enterprise Frontier Safeguards (EFS).